A podcast network just finished preparing a second machine for the tools that let Claude look up episode schedules. The developer ran one lookup, got an answer and declared the new machine working. A teammate asked how she knew which machine had answered.

The teammate has a point. On an MCP tunnel in Claude Enterprise with several installs, any connected tunnel client can receive a request, so the first host may have served that call. Proof for an added Docker Compose host comes from its own log.

She starts the stack:

```bash
docker compose up -d
```

Next she checks the connection. Then she tests the tunnel with a tool call, repeating it until the `mcp-proxy` log of the added host shows `request completed` with status `200` or `202`. That line on this particular host shows that it has handled a request.